Deciding between a short-lived and a longer-lived cache entry changes the write cost on Claude Opus 4.7. Writing a million tokens costs $6.25 with the 5-minute option and $10 with the 1-hour option, a gap of $3.75. Fetching a million cached tokens afterward is a cache read, charged at $0.50. These three rates make up prompt caching pricing for `claude-opus-4-7`, whose base input price is $5 per million tokens.